**Four Groups of Sprinto Tools Compared**

The Sprinto plugin in the Claude marketplace lists tools for several areas of work. Setting four of those areas side by side shows how the verbs in the tool names differ from one area to the next.

| Area | Tools whose verb is ADD | Tools with another verb |
|---|---|---|
| Risks | `action__ADD_BULK_ORG_RISK_ITEMS`, `action__ADD_CUSTOM_ORG_RISK_ITEM`, `action__ADD_ORG_RISK_MITIGATING_NOTE` | `action__APPROVE_RISK_V2` |
| Policies | `action__ADD_POLICY`, `action__ADD_POLICY_EXCEPTION` | `action__APPROVE_POLICY_V2`, `action__ASSIGN_POLICY_ACK_TO_EMPLOYEES` |
| Evidence | `action__ADD_MANUAL_EVIDENCE`, `action__ADD_MONITOR_CUSTOM_EVIDENCE` | `action__ARCHIVE_ORG_EVIDENCE_REQUEST` |
| Checks and monitors | `action__ADD_CUSTOM_CHECK`, `action__ADD_PROGRAMMABLE_MONITOR`, `action__ADD_MONITOR_EXCEPTION` | None in this group |

Risks and policies resemble each other in one respect: each group has an APPROVE tool, and both of those names end in `_V2`. Policies alone have an ASSIGN tool among these four groups, and evidence alone has an ARCHIVE tool.

Some words cross group boundaries in the Sprinto list. EXCEPTION appears once among the policy tools and once among the monitor tools. MONITOR appears in two of the check and monitor tools, and again in the evidence tool `action__ADD_MONITOR_CUSTOM_EVIDENCE`. CUSTOM is found in three groups, attached to a risk item, to monitor evidence and to a check.

By size, the risk and policy groups shown here hold four tools each, while the evidence group and the check and monitor group hold three each.